**How does my Unreal app tell the Zoom Meeting SDK which meeting to join, and where do I get that value?**

Use `ZOOM_MEETING_NUMBER`. In the Unreal Meeting SDK environment variables reference of the partner-built Zoom plugin (anthropics/knowledge-work-plugins on GitHub), this variable holds the meeting identifier, and it is needed both to join a meeting and to start one.

The reference names three places to get the number: the Zoom invite, the Zoom web portal, or the Meetings API. It is separate from `ZOOM_MEETING_PASSWORD`, which carries the meeting passcode and is only conditionally required.